**What allowing a host exposes in Chat on 3P**

Uploading an attached file to an outside host, or executing a script fetched from one, is possible for commands that Claude runs during Chat in Claude Desktop on third-party (3P), version 2.42304.0 or later. Any data readable in the sandbox can be sent to a listed host, and by default the user sees no approval prompt first. This applies to the advanced file analysis sandbox, where those commands execute, and to every host that `allowedEgressHosts` opens to sandbox commands.